`zoom_events:write:coeditor` and `zoom_events:read:list_coeditors` are the granular OAuth scopes for the two Co Editors endpoints of the Zoom Events API. The write scope belongs to the endpoint that adds or removes event co-editors, and the read scope belongs to the endpoint that lists them. The scopes reference in the Zoom plugin for Claude also gives their admin variants:

```
zoom_events:write:coeditor:admin
zoom_events:read:list_coeditors:admin
```